The Zoom AI Companion API, as inventoried by the rest-api reference of the Zoom plugin in Anthropic's knowledge-work-plugins repository, has one endpoint operation. That operation uses one path template, which is a URL path with a placeholder such as `{userId}`, and it is grouped under one tag, a label for a set of operations. The tag is named Archive, and the reference's tag index shows it holding 1 operation.